**Developer compared with Limited Developer**

The Developer role in the Claude Console includes every permission listed for the Limited Developer role and adds two: viewing session traces and downloading files. Both roles can use the playground and Claude Code, manage API keys and webhook endpoints, view usage and cost data, manage vaults and credentials, and view MCP tunnels.